**Q: What is growth-pulse supposed to do when the Mailchimp login has expired?**

The growth-pulse skill in Anthropic's Small Business plugin treats an expired-login or authorization error as connector health, not missing data. Claude is told to continue the growth brief without the email views and to put this line in the appendix instead of "no email data":

"Mailchimp: connection needs to be re-authorized — reconnect it in Connectors and rerun"

One check comes before writing that line. Claude is to confirm that the error did not come from the plugin's own registration, whose manifest key is `small-business:intuit-mailchimp`, while the owner's Mailchimp entry is live. If the owner's entry works, Claude uses it and says nothing about reconnecting.